**Two middleware, A then B, on an Anthropic SDK client. What path does a call take?**

Middleware is your code that runs around the SDK's HTTP traffic, and the path through it is symmetrical:

1. Your code makes the API call to the SDK.
2. The SDK hands the request to middleware A.
3. A forwards it to middleware B.
4. B forwards it to the HTTP client.
5. The response comes from the HTTP client to B.
6. B passes it to A.
7. A passes it to the SDK.
8. The SDK returns the result to your code.

Steps 2 through 7 repeat for every attempt, including automatic retries. Step 8 happens only after the last attempt. A sees the request first and the response last.